**Q: When the tabular-review skill creates our Google Sheet, it's set to "anyone with the link" so the team can jump in, right?**

No. The tabular-review skill in Anthropic's corporate-legal plugin specifically tells Claude not to default to "anyone with the link." Under the plugin's practice profile, the review grid is attorney work product. For that reason the skill's Google Sheets spec has Claude create the spreadsheet with restricted sharing, meaning owner only, and tell you to share it deliberately. If colleagues need access, for example to divide verification work, you grant that access yourself after the spreadsheet has been created.